A coding agent has the API summarize its history once the session reaches a certain size. Right after the summary arrives, the developer sees a 404 in the logs, followed by full-size uploads on every turn.

The agent pairs message threads (beta; a conversation stored server-side) with compaction at a token threshold, the `compact_20260112` edit, one form of which threads accept on the Claude API, Claude Platform on AWS, and Claude in Microsoft Foundry. After a response with `stop_reason: "compaction"`, the SDK thread helper's next turn gets a 404 error. The helper then either replays the full conversation, `compaction` block included, in a new create request, or stops using `thread`.

A replay has messages ahead of the block, so the API might not store it. If it doesn't, the helper replays every turn or stops using `thread`. Starting a new thread from only the block sends just the summary.